# Setup review: automated variance commentary and a live dashboard in Claude

An analyst submitted three items built in Claude for a colleague's review.

**Item 1: the `/variance-commentary` skill** (a saved procedure that Claude follows). It begins by asking for the cost center, month and export. Every variance above 10% or $10,000 gets an explanation, and each figure cites its export row. Open items are labeled "To confirm," assumptions come last, and nothing is sent or posted.

*Reviewer:* Approved. The row citations let me trace each number.

**Item 2: a scheduled task**, weekdays at 8:00 AM:

```
If a budget-vs-actuals export was added to the Close folder in SharePoint since 8:00 AM on the previous weekday, run /variance-commentary for cost center 410 and the month it covers, using that export. Make the draft a doc, in the order of commentary-template.docx. Do not send or post anything.
```

*Reviewer:* Two conditions apply. The Close folder and commentary-template.docx must be names that Claude can actually open through your connectors. Also, this task runs unattended, so it is appropriate only when the team doesn't regard the export as sensitive. Otherwise, run the skill manually after close.

**Item 3: a dashboard with live sharing (beta) about to be turned on.** The organization allows the feature.

*Reviewer:* Inspect every chart's query first. With live sharing, anyone able to open the dashboard sees results from your connection, whether or not they can reach the ledger, and so does anyone added afterward. What they can see extends to everything a shared query returns, including data left off the page. If they change a query's parameters, it continues to run with your access.